SEP-2085, on governance succession and amendment, sets the requirements for any Model Context Protocol (MCP) proposal that amends governance. SEP-3398 (Release Cycle Updates, accepted 2026-10-14) defers to it: such a proposal must meet the stricter proposal, comment-period, and approval requirements of SEP-2085. SEP-3398 also leaves the existing authority of Lead Maintainers in effect alongside its review and voting rules.